**Q: What does `multiagent_20261001` switch on if I don't configure anything extra?**

Two capabilities are enabled by default with that `multiagent` type in Claude Managed Agents (beta `managed-agents-2026-04-01`). The first is inline agents, which the orchestrator (the delegating agent) defines itself and which run on the orchestrator's model. The second is workflow runs, in which the orchestrator writes a program and the server executes it to run many agents and combine what they return. Both defaults matter if you pair a frontier orchestrator with cheap workers, because either one lets the orchestrator hand work to agents other than the worker you listed. Each can be turned off by setting `subagents.inline_agents` or `workflows` to `{"type": "disabled"}`.